A smart-home assistant on the Claude API has one tool that reads the thermostat and another that opens the garage door. Its developer shaved time off temperature questions by starting the tool mid-stream, as soon as the call's `content_block_stop` event arrived, and wonders whether the door tool can get the same treatment.

It should not. The standard practice is to check a response's stop reason before running any tool. Starting at `content_block_stop` is a deliberate exception, because the stop reason is still unknown at that moment, and that is why the technique is limited to read-only tools. If the response ends with anything other than `tool_use`, a temperature reading can simply be discarded, while an opened door has already moved.

So the thermostat read may start early, after its input is validated against the tool's schema. The door tool waits for the stop reason.